**Code review: a CloudTrail filter for Anthropic's CMEK key checks**

A team keeps its customer-managed encryption key (CMEK) for Claude Platform in AWS KMS and alerts on access-denied events in CloudTrail. On Claude Platform and Claude Enterprise, every check Anthropic makes on the key writes four such errors, all expected. This Python helper was proposed to suppress them. It works on values the team has already extracted from each event.

```python
def is_expected_cmek_check(associated_data):
    return associated_data == "Y21lay12YWxpZGF0aW9u"
```

**Reviewer:** The value is right. It is what appears in `requestParameters.encryptionContext.associatedData` on these events. It can't stand alone, though, because any caller can set it. With this rule, a denied call from someone else that carried the same string would vanish from our alerts. The filter has to match three values together: that one, `userIdentity.accountId`, and `resources.ARN`.

**Revised version:**

```python
KEY_ARN = "arn:aws:kms:<REGION>:<AWS_ACCOUNT_ID>:key/<KEY_ID>"

def is_expected_cmek_check(associated_data, account_id, resource_arn):
    return (
        associated_data == "Y21lay12YWxpZGF0aW9u"
        and account_id == "915198916910"
        and resource_arn == KEY_ARN
    )
```

**Reviewer:** Approved once the placeholders in `KEY_ARN` are filled with our key's region, AWS account ID and key ID. Callers should pass `userIdentity.accountId` as `account_id` and `resources.ARN` as `resource_arn`. Note that `915198916910` is the fixed value for the calling account and is separate from the `<AWS_ACCOUNT_ID>` placeholder in the key ARN. An event that matches only one or two of the conditions stays visible.